A news-digest app lets Claude look things up online before it writes each morning summary. The developer's dashboard shows tokens only, and the editor wants to know how much looking-up is going on. Building a separate counter seems like the only option.

The usage report already covers it. Besides uncached input, cached input, cache creation and output tokens, `/v1/organizations/usage_report/messages` tracks server tool usage, which means the use of server-side tools such as web search. The dashboard can draw that from the same endpoint that feeds its token charts, aggregated into `1m`, `1h` or `1d` buckets through `bucket_width`.

The endpoint is part of the legacy Usage and Cost API, supported for Claude Console organizations and called with an Admin API key or another Admin API credential. It isn't available to Claude Enterprise organizations. New integrations should use the Usage and Cost Analytics API (beta).